**No stitching of partial blocks**

A text block that Claude began before a pause and finished afterward needs no concatenation in application code. If the first request stopped at "An ind", the response that completes the block returns the earlier text and the new text together as a single block. This is how Resumable Messages (beta, Claude API) fills the `content` field: each completed block carries its output from all requests.